**`disable-model-invocation: true` in Claude Code skills**

The `disable-model-invocation` setting goes in a Claude Code skill's frontmatter:

```yaml
disable-model-invocation: true
```

With this value, the skill becomes user-only. Nothing from it loads, and it has zero context cost, until you invoke it. The setting is recommended for skills with side effects, because it saves context and ensures that they run only when you name them.